During a demo for his school's admissions office, Kwame's Rust chatbot shut down after one failed question. He had to restart it, and the message on screen gave only the outermost error label, with no underlying cause.

Both problems are solved in the Rust client from the Model Context Protocol (MCP) tutorial "Build an MCP client". Its terminal loop, `chat_loop`, matches on the result of `process_query`, the method that answers one question:

```rust
match self.process_query(query).await {
    Ok(response) => println!("\n{}", response),
    Err(err) => println!("\nError: {:#}", err),
}
```

A query error is printed without terminating the client, and the `Query: ` prompt comes back for the next question. The `{:#}` format prints the whole `anyhow` context chain on one line, meaning the labels added with `.context(...)` along with the error beneath them. Kwame should replace his `?` on `process_query` with this `match`.